A professor runs a small seminar-style clinic with a light caseload. She wants students to struggle through their own drafts and does not want finished documents handed to them.

The "teach" pedagogy posture in the legal-clinic plugin (anthropics/claude-for-legal repository) fits her aim. A pedagogy posture determines how work is divided between the plugin's skills and the student, and a supervising attorney selects one through `/legal-clinic:build-guide`.

Under teach, the skill doesn't produce work product. Students draft, the skill gives Socratic feedback, and it only shows models after two attempts. The `build-guide` skill describes teach as "Slowest, most pedagogical" and as good for seminar-style clinics or when learning is the primary goal. The professor accepts slower turnaround in exchange for students doing the drafting themselves. The line in her practice-area guide reads:

```
pedagogy_posture_default: teach
```